Before approving a proposal, a finance controller at a property-management firm has a question for her engineers: if one request involves both a cheaper model and Opus, is everything charged at the Opus price?

It is not. With the advisor tool, which Anthropic launched in beta on the Claude Platform on April 9, 2026, the executor (the Sonnet or Haiku model running the task) and the advisor (the Opus model it consults) are billed separately. Advisor tokens are billed at the advisor model's rates, and executor tokens at the executor model's rates.

Anthropic says the overall cost stays well below running the advisor model end-to-end. Its reasoning is that the advisor generates only a short plan, typically 400-700 text tokens, while the executor handles the full output at its lower rate. The response's usage block reports advisor tokens separately.